A florist with little coding experience has a results page open for her order-confirmation skill. She sees the first test case and wonders how to reach the others and how to hand in her comments at the end.

In the eval viewer of the skill-creator skill, from Anthropic's claude-plugins-official repository, she can move between test cases with the prev/next buttons or the arrow keys. Each case in the "Outputs" tab has a feedback textbox that auto-saves as she types. When she is finished, clicking "Submit All Reviews" saves all her feedback to a file named `feedback.json`.

She then returns to the conversation and says she is done, and the skill has Claude read `feedback.json`. A box left empty is taken to mean she thought that result was fine.